**Limits of Fusion's CAM API that shape a script**

Operations have to be created in their final sequence, because Fusion's API offers no way to reorder them. Boundaries need similar forethought: the setup's virtual stock is not selectable as one, and a stock-contour slot stays set once filled. The Claude for Manufacturing plugin's CAD adapter reference, which records these limits, suggests sketching a circle as the boundary or setting `useStockContours = false`. For chain side, it names a single control, `isReverted`.